A reviewer at an accounting practice is wary of any tool that discards existing valuations. Before letting one touch a client's swaps, he asks how much of the original pricing survives.

The core principle of `tres-asc845-swap-reprice-skill`, in the TRES Finance plugin for Claude Code, addresses this. For each parent transaction it calculates the difference between total outflow fiat (assets surrendered) and total inflow fiat (assets received), then distributes that difference across the inflows in proportion to their token amounts. This preserves the original pricing as a base and makes the minimum adjustment needed.

In the skill's worked example, an outflow of 100 tokens is worth $100, while inflows of 25, 25 and 35 tokens are worth $25, $25 and $35, or $85 in total. The $15 difference is spread over 85 tokens, giving $29.41, $29.41 and $41.18, which sum to $100.00.